The class `BetaAdvisorTool20260301` represents the advisor tool in the Claude API C# SDK. It is used on the beta endpoint, `client.Beta.Messages.*`, which works with the types in the `Anthropic.Models.Beta.Messages` namespace, including that namespace's own `MessageCreateParams`. Tools on a beta request are listed in a `BetaToolUnion` array, and `...` in the example stands for the tool's fields.

```csharp
Tools = new BetaToolUnion[] { new BetaAdvisorTool20260301 { ... } },
```